**Q: I'd have thought a proof checker does better when it can see how the solver reasoned. Does the math-olympiad plugin pass the thinking along to its verifier?**

No, it deliberately does the opposite. The math-olympiad skill in Anthropic's anthropics/claude-plugins-official repository lists "five things that change outcomes", and the first is to strip the solver's thinking before verifying. The stated reason is that "a verifier that sees the reasoning is biased toward agreement."

So the verifier is started in a fresh context, separate from the one in which the solver worked, and is given only the cleaned proof. How the solver arrived at the argument is withheld from it.